An airport parking site writes booking confirmations with PHP code that prints the first item of Claude's reply. It worked on Claude Opus 4.8. Changing only the model to Claude Opus 5 made that line throw an error.

The request has no `thinking:` argument, and the models read that absence differently. Claude Opus 4.7 and Opus 4.8 do no thinking when it is omitted. Claude Opus 5 has thinking on by default and runs it adaptively, meaning Claude decides when and how much to think, exactly as if `['type' => 'adaptive']` had been sent.

When Opus 5 thinks, a `ThinkingBlock` comes before the `TextBlock`, and reading `->text` on `content[0]` throws in the Anthropic PHP SDK. Checking each block's type fixes the confirmation page:

```php
foreach ($message->content as $block) {
    if ($block->type === 'text') {
        echo $block->text;
        break;
    }
}
```